**Procedure: turning off Unified Claude for a Claude Desktop 3P organization**

Unified Claude brings chats and longer tasks together in one experience, and current versions of Claude Desktop have it on by default. Organizations that manage Claude Desktop 3P in the Enterprise Admin Console control it with one switch. Turning it off turns off the Claude tab, and Code isn't affected.

1. Go to **Organization settings > Desktop 3P > Capabilities**.
2. Under **Allowed surfaces**, turn off the **Unified Claude** switch.
3. Click **Save changes**.

The switch sets the `desktopHome` setting to `standard` or `off`. The same steps turn the feature back on.

**Check group policies afterward.** A permission policy gives one group settings that differ from the organization-wide ones, and it has its own **Unified Claude** switch. Turning off a feature on the **Capabilities** or **Connectors** page doesn't take it from a group whose policy keeps that feature on. How to reach those groups depends on where the switch is:

| Switch | How to turn the feature off for a group whose policy keeps it on |
|---|---|
| Under **Allowed surfaces**, such as Code or **Unified Claude** | Change the group's policy. These switches have no **Turn off for everyone** button. |
| Other feature switches on **Capabilities** or **Connectors** | Click **Turn off for everyone** under the switch, and then click **Save changes**. |

Because **Unified Claude** sits under **Allowed surfaces**, finish by opening each policy under **Organization settings > People > Permission policies** that keeps it on, and turn it off there.